A hobbyist game developer has a throwaway prototype folder and no longer wants Claude's shell commands limited while working in it.

Those limits come from Claude Code's Bash sandboxing, which restricts where shell commands can write and which websites and servers they can reach. To turn it off for the project she is in, she runs `/sandbox`, goes to the **Mode** tab, and selects **No sandbox**.

The option isn't always there. **No sandbox** can be missing when two things are both true: an administrator turned on the `allowManagedDomainsOnly` setting, and she turned sandboxing on in her user settings file, `~/.claude/settings.json`. In that case, removing the `sandbox.enabled` key from that file restores the option, and sandboxing also turns off in other projects that rely on the file.